**What are these empty `thinking_delta` events?**

*Streaming Claude Opus 5.6 with `display: "summarized"`. I get a trickle of blank events, then the whole summary late. Bug?*

That's expected. Claude Opus 5.5 streams each thinking summary during the reasoning, while Claude Opus 5.6 returns each summary after the reasoning ends. The rest of the response still streams.

While Claude Opus 5.6 thinks, the API sends an empty `thinking_delta` event about once a second. Treat those events as a sign that the request is alive. Update the client to show progress during the wait, and if it has an idle timeout, reset that timer on any event, including the empty ones.